# How to list Connector Request Blocks with curl

A Connector Request Block stops an organization's members from asking for one directory connector in claude.ai. The List Connector Request Blocks endpoint of the Claude API returns an organization's blocks, the most recently set first. It is part of the beta Connectors API and works for Claude Enterprise organizations only.

**1. Pick a credential.** Use an Admin API key with the `read:connectors` or `read:org_audit` scope, or a Compliance Access Key with the `read:compliance_org_data` scope. That last scope is accepted only while the Compliance API is enabled.

**2. Send the request with the beta header.**

```bash
curl https://api.anthropic.com/v1/organizations/connector_request_blocks \
    -H 'anthropic-version: 2026-10-21' \
    -H 'anthropic-beta: ce-connectors-2026-09-16' \
    -H "Authorization: Bearer $ANTHROPIC_API_KEY"
```

The `anthropic-beta: ce-connectors-2026-09-16` line is required on every call. Leave it out and the reply is `404`, the same as for an endpoint that does not exist.

**3. Choose a page size.** The `limit` query parameter defaults to 20 and accepts values from 1 to 1000.

**4. Fetch further pages.** Each response has a `next_page` field, which is a string or null. When it holds a string, send that value back unchanged as the `page` query parameter, because the cursor is opaque. Here the shell variable `NEXT_PAGE` holds the previous response's `next_page`:

```bash
curl -G https://api.anthropic.com/v1/organizations/connector_request_blocks \
    --data-urlencode 'limit=1000' \
    --data-urlencode "page=$NEXT_PAGE" \
    -H 'anthropic-version: 2026-10-21' \
    -H 'anthropic-beta: ce-connectors-2026-09-16' \
    -H "Authorization: Bearer $ANTHROPIC_API_KEY"
```